A warehouse-robotics firm has already registered its AWS KMS key with Claude Platform on AWS. Now a developer wants the existing staging workspace to use it and is drafting a permission request for his role.

Linking a registered customer-managed encryption key (CMEK) to a workspace counts as a workspace operation. It is authorized by `CreateWorkspace` or `UpdateWorkspace`, and not by the key registration actions such as `RegisterKey`. Since staging already exists, he asks for `aws-external-anthropic:UpdateWorkspace`, which covers `POST /v1/organizations/workspaces/{id}`.

The request also has to include three KMS permissions on the key being attached:

```text
kms:DescribeKey
kms:Encrypt
kms:Decrypt
```

The principal doing the attaching must hold the workspace action and all three KMS permissions. A role that attaches the key while creating a workspace needs `CreateWorkspace` plus the same three.